Eliminating a sensitive data redaction pipeline is one of the results Anthropic lists for ASAPP, a company that builds AI for contact centers. That pipeline had removed sensitive information before requests went out over the public internet and restored it in replies. It became unnecessary once ASAPP's search for something more secure ended with accessing Claude through Amazon Bedrock.